**IPv6 in the sandbox** is a Claude for Government setting that lets tools running in the Claude Desktop sandbox reach IPv6-only hosts through the computer's own IPv6 connection. It does not bypass **Allowed network hosts**, the list of hostnames that tools may reach, which still applies. The setting is off by default and works with Claude Desktop 1.52386.0 or later on macOS and Windows; earlier versions ignore it.